**A workflow run still paused after the budget went up**

Raising or removing a budget in Claude Managed Agents (beta) restarts only the work that the budget itself stopped. If one workflow run hasn't moved afterward, check whether an interrupt paused it, because interrupted runs stay paused. For the runs that the budget did pause, the session marks the restart on its stream: each of them receives a `workflow_run.status_running` event once the work resumes.